A team building a meeting-notes summarizer on Claude through Amazon Bedrock has started adopting Anthropic's enterprise safeguards but postponed the storage step to next month. A developer updating the data-flow notes asks where copies of the transcripts and summaries go in the meantime.

For Enterprise Frontier Safeguards (EFS) on Amazon Bedrock, in beta, the answer depends on whether the customer's own Amazon S3 bucket is connected. Before it is, Bedrock keeps copies of prompts and responses in storage that AWS manages. That interim arrangement does not count as EFS, even when Bedrock already shows EFS as `enabled`.

The notes should therefore say that, for now, copies of the summarizer's prompts and responses sit in AWS-managed storage and that EFS is not live. Connecting the team's own S3 bucket is what ends that state, which is a reason to move the storage step earlier.